"Analyze sales data and create a presentation" sounds like a job to split up, with one Claude API call per Agent Skill (a folder of instructions, scripts and resources that extends Claude). That split is unnecessary. A complex workflow can draw on Anthropic's `xlsx` Skill, its `pptx` Skill and a custom Skill you uploaded, all within the same request, provided the code execution tool is included. In the Python SDK, the three are listed under `container.skills` in one `client.messages.create` call.